**Q: I keep several Python versions installed. Can I tell promptfoo which interpreter to use?**

You can, with the `PROMPTFOO_PYTHON` environment variable, which overrides the Python binary that promptfoo runs. The evaluation README for the Text-to-SQL with Claude cookbook, in Anthropic's claude-cookbooks GitHub repository, describes two kinds of value. One is a path to the binary:

```
export PROMPTFOO_PYTHON=/path/to/python3.11
```

The other is just the name of an executable that is in your PATH:

```
export PROMPTFOO_PYTHON=python3.11
```

Without this override, promptfoo runs `python` in your shell, and it reports "python: command not found" if no python binary is present.